A camping-gear shop's product-copy agent had been fixed to run inference in `"us"`. After switching it to a newer Claude model, the developer printed the agent's settings and found that setting gone, though no error had been raised.

In Claude Managed Agents (beta), this pin is `inference_geo` (Java, PHP: `inferenceGeo`; C#, Go: `InferenceGeo`), and it lives inside the agent's `model` value. An update to a new model replaces that whole value, so omitting `inference_geo` makes the agent lose its pin. There is one exception: if the agent lists other agents that have the same pin, the API returns a 400 error instead.

In both cases, send the pin in the update. In Python, where `agent` is the retrieved agent:

```python
updated_agent = client.beta.agents.update(
    agent.id,
    version=agent.version,
    model={"id": "claude-opus-5-6", "inference_geo": "us"},
)
print(updated_agent.model)
```

Other settings to keep, such as `effort`, belong in the same object.